Storing and comparing full request bodies is unnecessary on platforms where the Claude API can report a prompt cache divergence itself. The harness chains its requests: the opening request has no predecessor and passes `null`, and each one after it passes the prior response's `id`.

```json
"diagnostics": { "previous_message_id": "<id of the previous response>" }
```

The object goes on all requests, and the response's own `diagnostics` object says where the two parted. This feature is cache diagnostics, the preferred method where available; payload diffing covers platforms that lack it.